`AnthropicAWS`, the beta Python client for Claude Platform on AWS (the Anthropic-operated Claude platform reached through an AWS account), never picks a region on its own. It uses the AWS region for two jobs: signing requests with AWS Signature Version 4 (SigV4) and building the base URL. When it needs a region and finds none, it fails with an error. Passing `aws_region` at creation avoids that:

```python
from anthropic import AnthropicAWS

client = AnthropicAWS(aws_region="us-west-2")
```

A region is unnecessary when the client authenticates with an API key and the `ANTHROPIC_AWS_BASE_URL` environment variable holds a base URL.